**How to Set Up and Manage Memory in the Claude App**

Memory is the Claude app feature that carries a user's projects and preferences from one conversation to the next. It is fully optional and comes with granular user controls. On an Enterprise plan, admins can disable memory for their organization at any time.

1. **Turn the feature on.** Enable memory in Settings.

2. **Seed it from earlier work.** At initial set-up, you can let Claude generate memory from your past chats.

3. **Check what carried over.** Ask a question such as "what were we working on last week?" The answer shows what Claude remembers across your existing chats and connected tools.

4. **Read the memory summary.** The memory summary is the single place where Claude captures all its memories. You can open it in your settings to see exactly what Claude remembers from your conversations.

5. **Correct or steer it.** You can update the summary at any time by chatting with Claude. When you tell Claude what to focus on or what to ignore, it adjusts the memories that it references.

6. **Move memory in or out if needed.** Memory details can be brought over from a different AI tool. In the other direction, you can export your memory from Claude, either as a backup or for migration.